**Q: Just checking before I add it: I need my own Omega Point account for the Claude connector, right? And what data does it show me once I'm in?**

Yes, the Omega Point connector for Claude requires an Omega Point account. You authenticate with your own credentials, and you see only the data you are entitled to. Adding the connector from the Claude marketplace is therefore not enough by itself, since the account has to exist as well. Once you have signed in, the data you can see through the connector is limited to what your Omega Point entitlements cover.